A QA engineer ran a dozen throwaway experiments in Claude Code cloud sessions while trying out test strategies. Most of them went nowhere, and she wants them gone now without waiting for any retention period to run out.

Claude Code lets her delete individual cloud sessions at any time, so she can remove the dead ends one by one and leave the useful sessions in place. Deleting a cloud session permanently removes that session's event data. Since the removal is permanent, she should look through each session first and save any notes or output she still wants. Sessions she ran on her own computer with her claude.ai account are handled separately, through **Delete sessions stored by Anthropic** in Settings on claude.ai.